An internal-tools developer at an engineering firm keeps giving his operations agent new abilities. He wants to know how far that list can grow and how to strip it bare for a test.

The `tools` body parameter of the Update Agent endpoint in Claude Managed Agents (`POST /v1/agents/{agent_id}`, beta) holds the tool configurations available to the agent. It accepts three kinds of entry: agent toolset configurations (`BetaManagedAgentsAgentToolset20260401Params`), MCP toolset configurations (`BetaManagedAgentsMCPToolsetParams`) and custom tool configurations (`BetaManagedAgentsCustomToolParams`). The ceiling is 256 tools, counted across all toolsets together.

Because `tools` is a full replacement, each update that includes it must list everything the agent should keep. An empty array or null clears it, and omitting it preserves it:

```json
{
  "tools": []
}
```

Any MCP server that remains on the agent still needs a referencing `mcp_toolset`, since unreferenced servers are rejected.